Skill selection in the Claude apps is automatic. Claude chooses a Skill, a folder of instructions, scripts, and resources for a specialized task, based on what the request asks for. This holds for Anthropic's built-in Skills and for custom Skills that have been saved, with no manual triggering needed. The prompt "Create an Excel spreadsheet tracking monthly expenses with formulas for totals" invokes a Skill, for example. While Claude works, the Skill in use is mentioned in its chain of thought.